**Where agent transcripts live in the Kubernetes tier**

Conversation transcripts in the Kubernetes tier of the Claude Agent SDK hosting cookbook sit on the agent pod's ephemeral filesystem, and so does the map that links caller IDs to SDK IDs. Neither goes to a durable volume by default in this pod-per-session setup. The file responsible for writing both is `server.py`, and the location it uses is `/data`, the value of the `CLAUDE_CONFIG_DIR` environment variable.